`CountTokens` is the Amazon Bedrock API through which token counting for Claude is reached on bedrock-runtime, where the feature is stable. Token counting reports a message's input tokens ahead of sending. It is likewise stable on the Claude API, Amazon Bedrock, Claude Platform on AWS, Microsoft Foundry, and Claude Models on Google Cloud, whether Anthropic managed or Google managed.